**Agree and Proceed** is the button you select during your first Claude deployment in Microsoft Foundry. Selecting it does two things: it accepts the Azure Marketplace terms, and it subscribes you to the Azure Marketplace offer. Before you select it, you review those terms and choose an industry. The step fits the billing model, since Claude usage in Microsoft Foundry is paid for through the Azure Marketplace.